A consumption-based licensing model was something Syracuse University was working on with Anthropic, Jeff Rubin said in Anthropic's customer Q&A about the university's Claude rollout. Rubin, Syracuse's Senior Vice President and Chief Digital Officer, described its aim as letting the entire university use whatever Anthropic releases, without having to renegotiate each time something new comes out. He spoke of it as work in progress when asked what was next for Syracuse.